AI Fluency for Scientists (beta) on Claude Academy is built from short lessons, each lasting between 2 and 7 minutes. Most of these lessons are hands-on exercises that the learner carries out in Claude. For instance, the lesson on journal disclosure rules takes 3 minutes and supplies prompts to try in a Claude chat.